Config Zoom Room Controller Apps is the single endpoint in the Room Apps group under Zoom Rooms in the Zoom plugin's granular-scopes reference, which lives in Anthropic's knowledge-work-plugins repository. It requires the granular OAuth scope `zoom_rooms:write:zoom_apps:admin`. In that string, `zoom_rooms` is the product, `write` is the action, `zoom_apps` is the resource, and `:admin` is the suffix.